`limited` and `unrestricted` are the two networking modes of a Claude Managed Agents environment, and they set how much of the network the sandbox can reach. With `limited`, the agent's `web_search` and `web_fetch` tools reach only the hosts named in `allowed_hosts`, and every host on that list is open to the sandbox as well. With `unrestricted`, the whole sandbox has full egress, which goes well beyond the two web tools. Keep secrets and sensitive files out of an `unrestricted` sandbox, and let the user decide whether to use that mode after hearing the warning.